**Q: Python throws a TypeError when I do arithmetic on `amount` from the Claude cost endpoint. Which type should I expect?**

Write your code for both a string and a number. When reading `amount` from `cost_report` results in the Usage & Cost Admin API, the Claude Cookbook first tests `isinstance(amount, str)`. A string is converted with `float(amount)`, and if that conversion raises `ValueError` or `TypeError`, the amount falls back to 0. A value that is already numeric passes through untouched. With `result` as one entry in a time bucket's `results` list:

```python
amount = result.get("amount", 0)
if isinstance(amount, str):
    try:
        amount = float(amount)
    except (ValueError, TypeError):
        amount = 0
```

After this step, divide `amount` by 100 to get US dollars.